**Design note: where our team uses Claude Code**

**Question.** Should we limit Claude Code to generating code, or use it more widely?

**Decision.** We will use it throughout the project. Claude Code is designed as a coding partner for the entire lifecycle, able to help from initial setup to deployment and maintenance. That covers five stages: Discover, Design, Build, Deploy, and Support and Scale.

**Routine work that engineers may delegate.** Beyond writing code, Claude Code can be asked to:

- set up a project environment and install its dependencies;
- run a test suite and interpret what the results mean;
- stage changes and commit them with a descriptive commit message.

A new engineer, for instance, can ask Claude Code to prepare the environment and run the tests on the first day. An engineer finishing a feature can ask it to stage and commit the result.

**Shared knowledge.** Because the work spans many conversations and several people, our standards need a fixed home. That home is `CLAUDE.md`, the project file that Claude Code reads automatically. We will document architectural decisions and coding standards in the Project-scope file, which is checked into git and shared between engineers. Whatever is recorded there influences all future interactions, so Claude grows more effective as the file captures more of our patterns and requirements.

**Expected effort.** Claude Code acts as an effort multiplier, and its results improve with the context and structure that we give it. Engineers should therefore budget time for keeping `CLAUDE.md` accurate and for supplying the relevant files with each feature request.